To come back later to unfinished changes in a Claude Code worktree, answer "keep" as you leave. Both the folder and its branch then stay in place. Answering "remove" is destructive: the directory, the branch and every piece of work they hold are deleted together. Claude offers this choice through its keep-or-remove prompt at the end of an interactive session, whenever the git worktree it created (a separate checkout on its own branch) contains work such as changed files, untracked files or new commits.